# Decision guide: where Claude Science in Claude should run your code

Claude Science (beta) is now used in a Claude chat instead of a separate app, and it can run code in three places.

**Stay in the cloud when the default is enough.** Code runs there unless you choose otherwise. Data loaded in memory may be cleared sooner when a chat sits idle. Your files are not deleted, but Claude may have to rerun code to load the data again. Cloud code reaches only the sites that your plugins and settings allow. To add a site, open Settings > Capabilities, wait a few minutes, and start a new chat. Members on Team and Enterprise ask their admin to add it.

**Use your own computer for smaller jobs that should keep data loaded longer.** This option works through the Claude desktop app, and on Enterprise the admin must turn it on first. On a Mac or Windows PC the code runs by default in a virtual machine, which separates it from your other software and from files you haven't added.

**Connect remote compute for GPU work and other large jobs.** An HPC cluster or lab machine that you used with the standalone Claude Science app doesn't move over, so set it up again in Claude. Pro, Max and Ultra plans can do this. Team and Enterprise can do it where the feature is available and the admin allows it. The recommended connection is remote control over HTTPS, and SSH also works.

Availability narrows these choices for some organizations. On Team and Enterprise, features such as connecting to remote compute and searching scientific databases may not be available.